**`content.data` is unchecked input (Inference hooks)**

`content.data` in a file frame holds what the caller uploaded, with no checking by Anthropic, so it may be malformed or crafted to harm a parser. The descriptive fields deserve equal suspicion. A caller can pick `file_name`, which Anthropic may also clean or shorten, and can influence `media_type` and `size_bytes`. None of the three has to match the actual file. An AI security server for Inference hooks (Claude Enterprise only; file checks are in beta) must therefore handle the file frame as untrusted.